Devon builds a gateway that passes Claude's replies on to another service. To get the body as JSON or piece by piece, his code has always reached through the SDK's response object into the underlying HTTP object. He is upgrading the Anthropic Python SDK from 0.x to v1 and wants to know if the detour is still needed.

It is not. Raw responses, returned by `.with_raw_response`, expose `json()`, `iter_bytes()`, `iter_text()` and `iter_lines()` directly in v1, whereas 0.x required going through `response.http_response`.

```python
response = client.messages.with_raw_response.create(...)
data = response.json()  # 0.x: response.http_response.json()
```

On the async client he writes `await response.json()` and iterates with `async for chunk in response.iter_bytes():`. His metrics code can stay as it is, because `.headers`, `.status_code`, `.url`, `.request_id`, `.retries_taken`, `.http_response` and `.elapsed` are unchanged.